**If a math lesson's design drew on Illustrative Mathematics data, surely Claude credits IM in a footnote or rationale note?**

Not when the teacher isn't curriculum-confirmed for it. Under Anthropic's k12-lesson-plan-creation skill, when the loaded subject reference file identifies a source curriculum, for example IM (Illustrative Mathematics) for math or OpenSciEd for science, and the teacher is not curriculum-confirmed for it, Claude must never name that curriculum. The ban covers the whole output and every chat message, including headers, footnotes, rationale sections, facilitation notes, and the message that presents the finished materials. In the skill's words, the Knowledge Graph data "informs the design without being cited."